**Q: New to Claude Managed Agents. What are the steps to get my self-hosted sandbox worker to run one of my own functions as a tool for the agent?**

There are two steps, one on the agent and one on the worker. First, declare the tool: add an entry of type `custom` to the agent's `tools`. Second, register the implementation with the worker, the process in your sandbox that runs tools. With the SDK worker, `EnvironmentWorker` (Python, TypeScript and Go SDKs only), you do this through its `tools` factory, or `ToolsFunc` in Go.

The name ties the two halves together. The `name` in the declaration has to match the tool the worker registers, so an entry named `get_order_status` needs a registered tool named `get_order_status`. Claude Managed Agents is in beta.